**My `sh` request hook for the self-hosted Agent Proxy pipes input into `grep` and ends in `exit 0`. Could a failure in the middle let a request through?**

It could. Exit 0 from the hook, the executable named `request`, passes the request even if a program the hook started was killed. Write the hook to fail closed:

- Put `|| exit 1` on every read and command. The self-hosted Agent Proxy answers 503 on exit 1.
- Avoid pipelines, because in `sh` a pipeline's status is its last command's alone, so earlier failures are hidden.
- With `grep`, treat only exit 1 as no match.

For example, guard a read this way:

```sh
IFS= read -r line || exit 1
```